# How to Chunk Text by Character Count in Python

This procedure prepares documents for a RAG (Retrieval Augmented Generation) pipeline, where retrieved pieces of text, called chunks, are added to prompts for Claude on Google Cloud's Vertex AI. Use character-based chunking for code or technical content, where it is the most reliable option, and for documents of unknown format, where it is the safest bet.

**Step 1: Know the trade-off.** Character-based splitting is a form of size-based chunking, which produces chunks of roughly equal character or word count. No approach is more straightforward, and it behaves reliably across document types. Its weakness is that words get cut mid-sentence, and a chunk may lose the section header that explains its subject.

**Step 2: Plan for overlap.** Let every chunk carry some characters from its neighbors. Overlap preserves context better and avoids abrupt cutoffs.

**Step 3: Write the function.**

```python
def chunk_by_char(text, chunk_size=150, chunk_overlap=20):
    chunks = []
    start_idx = 0
    while start_idx < len(text):
        end_idx = min(start_idx + chunk_size, len(text))
        chunk_text = text[start_idx:end_idx]
        chunks.append(chunk_text)
        start_idx = (
            end_idx - chunk_overlap if end_idx < len(text) else len(text)
        )
    return chunks
```

**Step 4: Check the loop logic.** The `min` call stops `end_idx` from passing the end of the text. While text remains, the next chunk begins `chunk_overlap` characters before the previous one ended. Once the last slice has been appended, `start_idx` becomes `len(text)` and the loop exits. With the defaults, chunks hold up to 150 characters and neighbors share 20.